Organizations and child customers in eSentire Atlas are the subject of four tool names in one Claude plugin. `verify_child_customer` is the one named for child customers, and `get_organization`, `get_organization_tree` and `find_org_list` are named for organizations. All of them ship with atlasFindings, which the Claude marketplace lists for searching, investigating and acting on Atlas data.